Priya manages desktops for a logistics firm and has been asked to give staff the Claude Desktop app with third-party inference. She assumes she has to find a separate build of the app and doesn't know where a rollout would begin.

No separate build is involved. Claude Desktop on third-party (3P) is the standard Claude Desktop application plus a managed configuration, and that configuration is what activates third-party inference mode. Her rollout has four steps:

1. Check that the devices can run Claude Desktop on 3P.
2. Choose how to deliver the configuration.
3. Install the app.
4. Verify the deployment.

Since Priya wants to see it working before she touches the whole fleet, she can try Claude Desktop on 3P first by setting up a single machine.